The response's `injection_location` shows the effective injection setting of a Claude Managed Agents environment-variable vault credential. It always contains both `header` and `body` with their resolved values, however little the request specified. For example, a credential created through the API with only `{"header": true}` comes back as:

```json
"injection_location": { "header": true, "body": false }
```

Those two booleans state which parts of an outbound request receive the real secret.